**Q: I trade a bit of energy stuff on the side and someone mentioned there's an oil price add-on for Claude. What is it exactly?**

A: That sounds like "OilPriceAPI — Oil, Gas & Commodity Prices", a plugin listed in the Claude marketplace on claude.com. The listing has an "Add to Claude" button for adding it. In its own words, the plugin is "The energy commodity MCP server," an MCP server being a server that exposes tools for Claude to use. The listing says it provides real-time oil, gas and commodity prices, so its focus is energy market data such as crude, natural gas and refined fuels.